Mei is writing the small service that receives event notifications from Anthropic, and she needs the value that lets her code check each request's signature. She searches the Terraform attributes for it and finds nothing.

That value is the signing secret of an organization webhook endpoint, an HTTPS URL owned by the organization that receives a signed request for each event it subscribes to. In the Anthropic Terraform provider (public beta), the secret is not an attribute of `anthropic_beta_organization_webhook`, so Terraform does not store it. Mei obtains it from the API instead. After the endpoint is created, she regenerates the secret with this call, putting the resource's `id` in place of `{webhook_endpoint_id}`:

```
POST /v1/organizations/webhooks/{webhook_endpoint_id}/regenerate_signing_secret
```

She then stores the value that the call returns, since it will not be available through Terraform.